Chunk, CircleCI's autonomous agent built with Claude, started most of its work on its own, according to the CircleCI case study. More than 4 in 5 Chunk tasks triggered automatically at the point of failure, without a human stepping in. The case study also reported that the rate at which Chunk converted tasks into completed pull requests had more than doubled since launch.